# Questions and answers on installing and maintaining clinical-trial-forecast

Clinical-trial-forecast is a Claude Science skill in Anthropic's anthropics/life-sciences GitHub repository. Given a trial's NCT id, a question and source files, it returns a probability of success with a cited report and a simulation model. The answers below follow its README.

**Does the skill add packages to my machine?**
No. It installs nothing, and its scripts import only from the Python 3 standard library.

**Why are numpy, scipy and pandas listed as requirements?**
The model step needs them. That step is phase 4, in which an agent builds a Monte Carlo simulation and a critic reviews it.

**Which packages can I skip?**
Three are optional, and `requirements.txt` lists them. Figures call for matplotlib, the HTML report calls for markdown, and Parquet input to `scripts/add_data.py` calls for pyarrow.

**Can anything stay running after a session?**
It can. A workflow that finishes shuts down its own simulation jobs, but a session that ends early can leave a background job going. Search for it first, then stop it using the process ID that the search shows:

```
ps axww | grep "bg.py _run"
kill -- -PID
```

The second command ends both the job and the simulation it launched.

**What license applies?**
The license is Apache 2.0. Its text is in the skill's `LICENSE.txt` file.